A developer prototyping a travel-itinerary generator sets `ANTHROPIC_BEDROCK_REGION=us-west-2` and runs the `ant` CLI, expecting Claude requests to go through Amazon Bedrock. They appear to go somewhere else. His shell profile still exports an Anthropic key from an earlier project.

That leftover key is a likely cause. In `ant`, several settings outrank the Bedrock region and can route the request away from Bedrock. All of these should stay unset:

* `ANTHROPIC_API_KEY` and `ANTHROPIC_AUTH_TOKEN`
* an `ant` profile chosen with `--profile` or `ANTHROPIC_PROFILE`
* Workload Identity Federation variables
* settings for other cloud platforms

He removes the exported key, drops any profile selection, and checks for the remaining items. With none of them in the way, the region setting (the variable or `--bedrock-region`) makes the latest `ant` version send the request to `bedrock-runtime`.